Mireille, a statistician, runs her main Claude Code conversation at a high effort level and hands side jobs to subagents that use a different model. She asks a colleague whether those helpers work at the same effort as her main session.

In Claude Code 2.1.317 they do not. That release changed subagents and teammates that run on a different model from the main conversation: they now use that model's saved effort level, or the model's default, instead of the session's effort level.

The condition is the difference in model. For Mireille's helpers, the level that counts is the one saved for the model they run on. If she has saved no level for that model, its default applies, whatever she chose for the session.